Two teams are adding Claude-account login. Amara's public budgeting app has a launch announcement to schedule. Devin's equipment tracker will only be used inside his own organization. Both ask how soon it can go live.

With Sign in with Claude, a beta feature, the answers differ. Anthropic reviews an app before everyone can use it, and there is no set review time, so Amara shouldn't tie her announcement to an expected approval date. She verifies her app's domain, publishes the app for review, and waits.

Two cases allow a developer to skip both domain verification and review: the organization has invoiced billing, or the app is limited to the developer's own organization. Devin qualifies under the second if he limits the app that way. Amara could skip the steps only if her organization has invoiced billing.